Lost webhook events are a consequence to plan for when the Default Workspace's encryption key becomes unusable to Anthropic. During that period, endpoints relying on the key lose their events. This is how organization webhooks (beta) behave under CMEK (customer-managed encryption keys) on Claude Platform. CMEK doesn't turn the feature off, and it can still be used through the Claude API.